Elena consults for a retailer and runs Claude Code through a cloud provider. She doesn't use an Enterprise Admin Console sign-in, but an API key variable from an earlier project is still set in her shell. When she wants Claude to script a sweep across the codebase, restarting keeps producing `couldn't read your organization's settings or policy`.

The sweep needs Code Mode, the experimental feature in which Claude writes JavaScript that makes several tool calls. Cloud provider users without that sign-in have an alternative to asking an administrator to allow `api.anthropic.com`:

```bash
unset ANTHROPIC_API_KEY
claude auth logout
```

Before running it, Elena should know that `claude auth logout` also removes saved MCP server logins and plugin secrets. She then starts a new session. Anyone whose Enterprise Admin Console sign-in ended runs `claude auth login` and selects the organization instead.